**My Claude Code HTTP hook sends "Bearer " with no token**

*I exported `MY_TOKEN` and put `$MY_TOKEN` in the Authorization header. I assumed any environment variable gets expanded there, but the server sees an empty value. Is the syntax wrong?*

The syntax is fine. The `headers` field of an HTTP hook holds extra HTTP headers as key-value pairs, and its values accept either `$VAR_NAME` or `${VAR_NAME}`. Being exported isn't enough, though. Claude Code resolves only the variables named in that hook's `allowedEnvVars` list, and it replaces a reference to any unlisted variable with an empty string, which produces exactly what you're seeing. Without `allowedEnvVars`, no interpolation works at all. List the variable and the token gets filled in:

```json
{
  "type": "http",
  "url": "https://hooks.example.com/pre-tool-use",
  "headers": { "Authorization": "Bearer $MY_TOKEN" },
  "allowedEnvVars": ["MY_TOKEN"]
}
```